**Experienced coder here. Is Claude's CMS Coverage connector useful at the code and modifier level, or is it just high-level policy?**

It goes down to the level you work at. Through the CMS Coverage connector, Claude can find Medicare Part B billing articles that contain CPT/HCPCS codes, ICD-10 diagnosis codes, modifiers and documentation requirements. Coders and billers use these to submit clean claims and avoid denials.

Ask specific questions, and name the state when you need a regional answer. Examples include "What modifiers are required for billing wheelchair accessories in Texas?" and "What are the covered ICD-10 codes for diabetes self-management training?" The data that comes back may be governed by third-party license agreements, which you accept by connecting. Part A and Part D are outside its scope.